Atlassian Teamwork Graph CLI, a Claude marketplace plugin for coding agents like Claude Code, comes with five example prompts in its listing, to be tried after running `/twg-setup`:

- "Draft a Jira issue from this PR and link it to the epic"
- "What are my open Jira issues?"
- "Summarize the work I did this week"
- "Find the Confluence page related to this feature"
- "Create a Bitbucket PR for my current branch"